**Q: When my agent phones someone through AgentPhone, who actually does the talking? And can I see afterwards what was said?**

There are two ways to run a call with AgentPhone, the connector in the Claude marketplace that gives AI agents a phone line. You can place the call with a built-in AI that holds the conversation, or you can drive the call with your own webhook, which is an endpoint that you supply. The calls capability also provides full transcripts, so you can read what was said. The connector's call tools include `make_call`, `make_conversation_call`, `get_call` and `list_calls`.